Volunteers at a community garden draft grant proposals in Word, and a Claude feedback tool critiques them against a funder's web page. The developer attached both to each test case and is surprised that the eval report shows small buttons instead of previews.

That is the intended behavior of a hillclimb `report.html`. In the hillclimb state schema v2, which describes the `state.json` it is rendered from, an `Attachment` of kind `file` (docx, pptx or anything else) and one of kind `url` both appear as a download/open chip.

```json
[
  { "kind": "file", "ref": "inputs/proposal.docx" },
  { "kind": "url", "ref": "https://example.com/funder-guidelines" }
]
```

To read a proposal in place, the developer can attach a `pdf` or `text` version, since those kinds render within the page. Attachments of every kind, chips included, have a Hide/Show toggle.